**I'm about to verify my personal Claude account. Can I do the whole thing from my desktop using the passport scan I have saved?**

No, the saved scan won't be accepted. For identity verification on Claude as an individual, have two things ready before you start:

- **A valid government-issued photo ID.** This must be the physical document, in your hand. Scans, photocopies and screenshots are not acceptable.
- **A phone with a camera.** You may be asked to take a live selfie with your phone, so keep it nearby even if you normally use Claude on a computer.

Your actual passport works, provided it is legible, undamaged and not expired.